# Troubleshooting: `content` is `null` in Amazon Bedrock memory versions

**Symptom.** You call the beta List Memory Versions endpoint for a Managed Agents memory store on Amazon Bedrock, and a version's `content` field is `null` instead of the memory's UTF-8 text.

Three conditions produce a `null` there, and the neighbouring fields tell them apart.

**Cause 1: the basic view.** The `view` query parameter decides whether a `memory` or `memory_version` object carries its `content`. Retrieve operations use `full` by default, while list, create and update operations use `basic`. A list request without `view` therefore omits the text. Add `view=full` to get it, and expect at most 20 items per page in that mode.

**Cause 2: a deletion.** When `operation` is `deleted`, `content` is `null` in either view. So are `content_sha256`, the 64-character lowercase hex SHA-256 digest of the text, and `content_size_bytes`, its size in bytes.

**Cause 3: redaction.** A redacted version has `null` in `content`, `content_sha256`, `content_size_bytes` and also `path`, which otherwise holds the memory's path at the time of the write. Check `redacted_at` and `redacted_by`: they stay `null` until a version is redacted, and then give the time and the caller responsible.

| What you see | Cause | Does `view=full` return the text? |
|---|---|---|
| Digest and size present, `content` is `null` | `basic` view | Yes |
| `operation` is `deleted` | Deletion | No |
| `redacted_at` is set, `path` is `null` | Redaction | No |

If you are looking for who redacted a version, an agent session is never the answer. No memory tool redacts, so `redacted_by` is always a person, an IAM role, an IAM user or an AWS account's root user.